`search.md`, under `shared/latency-optimization/` in the claude-api skill, holds the search procedure of the `latency-optimize` workflow. The procedure takes many candidate latency changes for a Claude API application and weighs them against each other on an eval. An agent opens it only when the work reaches that stage. The workflow's ground rules hold during a search as they do elsewhere: the current setup is timed beside each change within the same run, and a difference inside the noise is reported as "can't tell".